# `/teaser` compared with its neighbors in the Investment Banking plugin

Anthropic's anthropics/financial-services repository on GitHub contains an Investment Banking plugin with several commands that take a company as their argument. Two of them produce one-page documents, so they are easy to confuse.

| Command | What the README says it produces |
|---|---|
| `/teaser [company]` | Anonymous one-page company teaser |
| `/one-pager [company]` | One-page strip profile for pitch books |
| `/cim [company]` | Draft Confidential Information Memorandum (CIM) |
| `/buyer-list [company]` | Strategic and financial buyer universe |

Of these four, `/teaser` is the one described as anonymous. Its command file calls the result a "blind teaser" and gives the description "Draft an anonymous one-page teaser".

**Command versus skill.** The name `teaser` refers to two things in the plugin. One is the slash command, defined in plugins/vertical-plugins/investment-banking/commands/teaser.md. The other is a skill, which the README lists under Deal Materials alongside `cim-builder`, `process-letter`, `buyer-list` and `datapack-builder`. The command file links the two: it directs Claude to load the `teaser` skill and create a blind teaser for the specified company.

**With a name versus without one.** Although the finished teaser is anonymous, the command's input is a company name, and its argument hint is "[company name]". Supplying the name is not required to start. The command file tells Claude to use a company name whenever one is provided. In the other case, where no name accompanies the command, Claude is instructed to ask the user for the company details to anonymize.